**Isn't Microsoft Foundry just one platform? I expected interleaved thinking on Claude Opus 5.6 whichever way it's hosted.**

The hosting variant changes the answer. For interleaved thinking (Claude's reasoning between tool calls), Microsoft Foundry (hosted on Azure) has a shorter model list than Microsoft Foundry (hosted on Anthropic), and Claude Opus 5.6 is one of the gaps. These models appear only under the Anthropic-hosted variant: Claude Fable 5.2, Claude Fable 5.1, Claude Fable 5, Claude Mythos 5.2, Claude Mythos 5.1, Claude Mythos 5, Claude Opus 5.6, Claude Opus 4.7, Claude Opus 4.6, Claude Sonnet 4.6 and Claude Opus 4.5. Claude Opus 4.5 is in beta there and interleaves only with the deprecated extended thinking and the beta.